A carpenter who has never shared his online banking password with anyone hesitates at the idea of an AI assistant reading his accounts. Would he have to type the password into a chat?

He would not. In Personal Finance in Claude, which Anthropic announced on November 5, 2026, accounts are connected only once the user signs in to the bank personally through Plaid, a service that connects apps to banks. During that Plaid sign-in he agrees to Plaid's terms and approves Claude's read-only access, which lets Claude view account information without moving, managing, or investing money. Because the sign-in happens there, Claude doesn't ask for or see his bank password. Until he completes that step himself, no account of his is linked.